Two engineers on a concert-ticket help desk disagree. Their Claude Fable 5.2 chat sometimes edits earlier messages, and the next request fails. One wants failures hidden for good, and the other wants them visible.

The failure is the prefix check: changing `system`, `tools` or earlier messages and then sending thinking blocks back invalidates those blocks. The setting `thinking.block_binding.prefix_mismatch_behavior` offers two production choices. With `"error"`, the default, the request gets a 400 error, which suits code where a mismatch can only mean a bug. With `"drop_block"`, which requires the `thinking-binding-controls-2026-08-01` value in the `anthropic-beta` header, the API removes the affected blocks and continues without that reasoning.

Hiding failures permanently is the wrong use. `"drop_block"` is a stopgap while the edits get fixed, because dropping blocks can raise output tokens. Meanwhile, the team monitors the `input_transformations` entries.